**What happens to my Claude Code cloud session if I wander off for a while?**

*I like to leave a session open over lunch, sometimes overnight. Does the machine keep running until I come back, and do I lose my files if it doesn't?*

In Anthropic-hosted environments, the session's VM doesn't stay up while idle. After a few minutes without activity, it pauses with its files saved, so the pause itself doesn't discard your work. A paused VM isn't held forever, though, because it can later be reclaimed.

There is also an organizational exception. If the session runs in a personal environment and your organization has turned off personal environments, the paused VM can't restart.